A graduate student in microbiology is about to paste her lab notes, draft figures and raw results into an AI chat, deciding file by file on impulse what to include.

AI Fluency for Scientists, a beta course on Claude Academy, advises pausing first. Its opening section, "Lay the groundwork," asks scientists to make a plan before they give an AI their work. The plan has two parts: how they will collaborate with the AI, and which data they feel comfortable sharing with it. By finishing that section, she would understand different approaches to collaborating with AI and have her own rules for what she wants to share, so later choices follow a plan instead of the moment.